A Rails team lead changed two files in the `anthropic` gem, ran the project's formatter to be tidy, and now faces a diff full of files she never opened. CLAUDE.md in anthropics/anthropic-sdk-ruby explains the cause. CI doesn't check formatting, so a whole-tree `./scripts/format` also reflows long lines and restyles `rbi/` and `sig/` files, the Sorbet and RBS signatures, that had nothing to do with the change.

The guide advises formatting only the files that were touched, for example:

```
bundle exec rubocop -a <files>
```

She also need not wrap long lines to satisfy CI. Rubocop, the Ruby linter, runs with `Layout/LineLength` excluded, so line length is never what fails a build. Trailing whitespace, which is easy to pick up while resolving a sync conflict, and missing parentheses do fail it.